An observability vendor's setup checklist asks a car-rental company for a role that can create and edit monitoring exports on Claude Platform on AWS. The developer responsible for the booking chatbot, one of six workspaces, is about to approve it as a small request.

A monitoring export here is a telemetry destination, and two IAM actions cover the request:

| Route | Action |
| --- | --- |
| `POST /v1/organizations/telemetry_destinations` | `CreateAccountTelemetryDestination` |
| `POST /v1/organizations/telemetry_destinations/{id}` | `UpdateAccountTelemetryDestination` |

The grant is larger than it looks. A single destination can export telemetry from every workspace in the organization, in every region. Both actions are account-scoped and need `Resource: "*"`, so attaching the booking workspace's ARN has no effect and cannot shrink the grant. These two actions should go only to principals trusted with all of the organization's telemetry.